The session budget is the spending cap for a Claude Managed Agents (beta) session, and it includes the cost of workflow runs. A workflow run is the background execution of an agent-written program that runs many agents, and each of those agents uses tokens. Set a budget when the agent can use dynamic workflows. The amount is expressed in cents, which means that a value of "500" caps the session at $5.